**Why does `top_p` fail when I haven't upgraded my API version?**

*Confused here! I heard the sampling settings were removed in Claude API version `2026-10-21`, but I'm on an older version. I moved to a newer Claude model, kept my custom `top_p`, and now get a 400.*

The model is what rejects it. On API versions before `2026-10-21`, a non-default value for `temperature`, `top_p` or `top_k` returns a 400 error on Claude 4.7 and later models, and also on Claude Mythos Preview. An older API version therefore doesn't let you tune these settings on those models. The recommended fix is to omit the parameter and steer the model through your prompt. Omitting it also prepares the code for `2026-10-21`, where all three parameters are removed for every model.